**Are MCP Core Maintainers just senior code reviewers?**

*I pictured them as the people who review the hardest PRs and not much else.*

Their job is broader. In SEP-2148 (the Model Context Protocol Contributor Ladder, created 2026-01-15), Core Maintainers carry final technical decision authority when an issue is contested or cuts across the project. They act as stewards of MCP's vision and design principles, make governance and policy decisions, and represent MCP externally. Succession planning and community health fall to them, along with ensuring restraint and sustainability as the protocol evolves. They are also responsible for taking part in Core Maintainer meetings and Core Maintainer meetups.